**`Plugin "<name>@synced" is required by your organization and can't be disabled here`**

Claude Code shows `Plugin "<name>@synced" is required by your organization and can't be disabled here` as a plugin error. The plugin's name fills the `<name>` placeholder, and `@synced` follows it for a synced plugin. The message says that your organization requires this plugin, so Claude Code doesn't let you disable it there.